**`status.type` values of an Academy Enrollment**

`status.type` shows how far a member got in a Claude Academy course. `enrolled` means the member has enrolled, `in_progress` means they have started a lesson, `completed` means they have completed the course, and `withdrawn` means they have withdrawn from it. Treat any unrecognized type as not completed. The field appears in results from the Claude API's List Academy Enrollments endpoint, which is available to Claude Enterprise organizations without HIPAA readiness enabled through an Admin API key with `read:academy`.

```json
"status": {
  "type": "in_progress"
}
```